**Prevent the mismatch, or fix its outcome**

A developer who wants every request to Claude Fable 5.1 to behave one way when thinking blocks are resent has two options. One is to name the outcome of a failed prefix check (the comparison of a block with the content before it) through the beta setting `thinking.block_binding.prefix_mismatch_behavior`. The alternative is never to cause a failure: leave `system` and `tools` untouched for the conversation, echo assistant turns verbatim with empty thinking blocks intact, and add news only as a final message that then stays put. Code with those three habits is called append-only.